Citations drawn from training data instead of a current database are treated as unverified by Anthropic's Claude for Legal plugins, which flag them `[verify]`. Every citation falls into that category until a research tool is connected. Claude Code users have no connector to add, because the research MCP (the plugin's link to the research tool) is already listed in the plugin's config; an authorization prompt appears when a skill first requires it. Claude Cowork users make the connection themselves by adding CourtListener under Settings → Connectors.